**We moved our Inference hooks handler to a new route and left a redirect on the old one. Fine to keep the old URL configured?**

Have your administrator update it. For Inference hooks, a Claude Enterprise feature, the configured URL must be the final destination, and your AI security server must respond without redirects. Pointing Anthropic at an address that forwards somewhere else breaks both rules.

Changing routes is otherwise unrestricted. Anthropic sends an HTTPS `POST` to the whole URL exactly as the administrator configured it, and there is no fixed path suffix added on the end. Any path that suits your server works, so a URL such as `https://hooks.example.com/v2/verdict` is acceptable as long as the server answers the `POST` directly at that address.